**Q: What outcomes should my Rust code handle for each request in a Claude message batch?**

In the Claude API Rust SDK, every line of Message Batches API results has a `result` field of enum type `MessageBatchResult`. `Succeeded(result)` carries the reply in `result.message`, and `Errored(result)` carries the failure in `result.error`. The other cases, a canceled or an expired request, can share a catch-all arm where `.kind()` tells you which one occurred:

```rust
let id = line.custom_id;
match line.result {
    MessageBatchResult::Succeeded(result) => println!("[{id}] {:?}", result.message.stop_reason),
    MessageBatchResult::Errored(result) => {
        eprintln!("[{id}] {:?}", anthropic::ErrorEvent::from(&result.error).kind());
    }
    other => eprintln!("[{id}] {}", other.kind()), // canceled or expired
}
```

Here `line` is one item from the stream returned by `batches.results(&batch.id)`.